`clls_` and `cse_` are the two session ID prefixes in the Compliance API for Claude Enterprise. The first belongs to local sessions, which run on users' machines; the second belongs to remote sessions in the cloud. A remote session's `product_surface` is one of three values: `cowork_remote`, `claude_tag`, or `claude_projects`. Coverage for `cowork_remote` is stable, while the other two products are covered in beta.